**Q: I kept the unified Claude experience disabled for our Team organization, yet there's a Chat and Cowork unified page in analytics. Did somebody enable it behind my back?**

The page alone doesn't tell you that. It appears under Apps in the analytics dashboard for every organization that can turn on the new unified Claude experience, whether or not the experience is on yet. Seeing it means your organization is able to enable the experience, which brings chat and Cowork into one conversation. To confirm the actual state, look at the Chat and Cowork unified setting in Organization settings > Capabilities, which is what turns the experience on for the organization.